A game studio producer has been tracking a console port with the project-artifact plugin on his laptop. A teammate asks where the plugin's settings for the project are kept, and which copy of the page she should be looking at.

The plugin, which builds living status pages in Claude Code, separates the two. Per-project state, meaning the config and the latest render of the page, lives in the plugin's data directory on the producer's own machine. The published artifact on claude.ai is the shareable copy. So the teammate should open the published page once he shares it from the claude.ai viewer, while the working files that drive the project's page stay local to the laptop where he runs the plugin.